# Planning memo: one workspace or all of them for a federation rule

**To:** platform team
**Subject:** workspace settings for the new Workload Identity Federation rules

Workload Identity Federation (WIF) mints short-lived Anthropic access tokens for workloads whose JWTs satisfy a federation rule. Each rule targets a service account, and creating a rule requires a workspace decision: send `workspace_id`, or set `applies_to_all_workspaces` to `true`.

**The nightly report job uses one workspace.** Its rule names that workspace in `workspace_id`, a `wrkspc_...` ID. Tokens minted under the rule are subject to that workspace's quota, billing and rate limits. Two conditions must hold first: the workspace has to be in the same organization, and the rule's target service account has to be one of its members.

**The shared evaluation runner works everywhere.** Its rule sets the boolean `applies_to_all_workspaces` to `true`, which enables the rule in every workspace in the organization instead of naming one. This affects the exchange as well: when a rule is enabled for all workspaces, the request to `POST /v1/oauth/token` must include its own `workspace_id` to say which workspace the token is scoped to.

**Proposed values.**

| Rule name | Workspace setting | `token_lifetime_seconds` |
| --- | --- | --- |
| `nightly-report` | `workspace_id` | `7200` |
| `eval-runner` | `applies_to_all_workspaces: true` | `3600` (default) |

Both names fit the pattern `^[a-z0-9-]+$` and the 1 to 255 character limit, which apply equally to issuer and service account names. Both lifetimes are integers inside the permitted range of `60` to `86400`, or 1 minute to 24 hours. An earlier proposal of `172800` for the report job is dropped, because Anthropic rejects out-of-range values at request time.